# Troubleshooting work items in a self-hosted environment (Anthropic TypeScript SDK)

A work item is the unit that a self-hosted environment claims in order to serve a managed-agents session. These entries cover the beta worker and poller under `client.beta.environments.work`.

## `handleItem()` does not know which item to serve

`handleItem()` serves one work item that has already been claimed, such as one that an `ant beta:worker poll --on-work` script passed to a fresh process. With no arguments it relies on `ANTHROPIC_WORK_ID`, `ANTHROPIC_ENVIRONMENT_ID`, `ANTHROPIC_SESSION_ID` and `ANTHROPIC_ENVIRONMENT_KEY`. Inside that command, `client.beta.environments.work.worker({ workdir: '/workspace', tools }).handleItem()` is enough. When you hold the work object in code, supply the values yourself:

```ts
await client.beta.environments.work.worker({ workdir: '/workspace', tools }).handleItem({
  workId: work.id,
  environmentId: work.environment_id,
  sessionId: work.data.id,
  environmentKey: process.env.ANTHROPIC_ENVIRONMENT_KEY!,
  workSecret: work.secret ?? undefined,
});
```

## An item stops when the poller loop body returns

That is how the `WorkPoller` behaves. `client.beta.environments.work.poller({ environmentId, environmentKey })` does nothing beyond polling: it claims items, yields them one by one, and stops an item once your loop body returns. Await the session's work inside the body.

## Both the poller and `handleItem` are responsible for stopping

If you iterate the poller yourself and pass each item to `handleItem`, use `autoStop: false`, since `handleItem` already stops the item.

## The worker loses a work item during a tool call

Look for a custom tool whose `run` blocks the event loop, for example through a CPU-bound loop, `fs.readFileSync` or `execSync`. Blocking can cost the worker its item. Replace synchronous calls with awaited async APIs, and send CPU-heavy work to a worker thread or child process.